Quality came before wider rollout in Block's plans for customer-facing AI products, even though some agentic products already existed in its ecosystem. Block engineer Bradley Axen saw the main opportunity in a large language model turning a person's intent into actions on Block's systems, and said, "We're learning what works and how to make it easier for people to pick it up." Anthropic's case study places that learning in Block's internal use of codename goose, its agent powered by Claude in Databricks.